A support-ticket triage service stores Claude's answer for each ticket, and its developer also wants to record the status code and headers that came back. So far the only way they have found is to run traffic through a local proxy and read it there.

The Anthropic Rust SDK (in beta) can hand over those details directly. Put `with_response()` on the call before `.await`, and the result carries the status, the headers and the body.

```rust
let response = client.messages().create(params).with_response().await?;
println!("{} {:?}", response.status(), response.headers());
println!("{}", response.into_body().text());
```

`response.status()` gives the status and `response.headers()` gives the headers. `response.into_body()` gives the body, and on this Messages call `.text()` reads the reply text that the service was already saving.